**Where to allow sandbox sites and folders after Claude Code 2.1.359**

Sites that the Claude Code sandbox should reach belong in `sandbox.network.allowedDomains`, and folders it should allow belong in `sandbox.filesystem.allowWrite`. Those two locations were the guidance given with a breaking change on January 5, 2027, in version 2.1.359. The change brought the sandbox, along with HTTP hooks, under the `allowManagedPermissionRulesOnly` setting.